**We run two EFS buckets in one AWS account. What keeps the `anthropic-efs-` roles of one from reaching the other?**

The bucket policy does. In the Terraform setup for Claude Platform's Enterprise Frontier Safeguards (EFS), each customer-held S3 bucket's role names contain a 20-character `role_digest` made from `organization_id`, `user_profile_id` and `bucket_name`.

The statement `OnlyThisStacksAnthropicRoles` denies all S3 actions to IAM roles named `anthropic-efs-*`. Its one exception is for roles in the bucket's own AWS account, with no path, whose names match `anthropic-efs-<role_digest>-*`. The other bucket's roles carry a different digest, so they are refused. A second statement, `NoAnthropicRoleUnderAPath`, denies any `anthropic-efs-*` role that sits under a path.

If a role of yours needs the bucket, keep `anthropic-efs-` out of its name and path.